# Review notes: porting a Claude Opus 4.1 request builder to Claude Opus 5.6

These comments are on a Python service that builds Messages API requests for Claude Opus 4.1 and is moving to Claude Opus 5.6. Each one also says which other starting models share the change.

**Thinking.** A token budget for thinking becomes an effort level, as it does from Claude Opus 4.6 and 4.5. Any request with the `disabled` thinking type loses it, which also holds from Claude Opus 5, 4.8, 4.7, 4.6, 4.5, and Claude Sonnet 5. The `between_tools` removal concerns Claude Sonnet 5.5 only.

**Forced tool use.** Switch to `auto`. The starting models are the same ones that drop `disabled`.

**Sampling and prefill.** Delete sampling parameters (shared with Claude Opus 4.6 and 4.5) and prefilled assistant turns (shared with Claude Opus 4.5).

**Structured outputs.** Move from `output_format` to `output_config.format`, a change that Claude Opus 4.5 code needs too. Strip nonstandard keywords such as `nullable` from output schemas and strict tools, and add handling for output that fails the schema. Those two steps also apply from Claude Opus 5.5, 5, 4.8, 4.7, 4.6, 4.5, Claude Sonnet 5.5, and Sonnet 5.

**Items listed for Claude Opus 4.1 alone.** Update the text editor tool if the service uses an earlier version, and add a branch for one more stop reason:

```python
response = client.messages.create(...)

if response.stop_reason == "model_context_window_exceeded":
    # Handle this stop reason
    pass
```